**Fixing `tag_value_not_on_list`: add or restore**

`tag_value_not_on_list` tells you that a project tag key accepts only the values on its list and that the value you sent isn't active there. The Claude Admin API returns it with status `400` in the project tags beta. The remedy depends on the value's state. Normally you add the value to the list. An archived value is the exception, because an owner has to restore it.